**Counting `agent.tool_use` events to measure tool activity in Claude Managed Agents, and the total looks way too low. My agent uses MCP servers and a couple of custom tools as well.**

That event covers only the built-in tools of `agent_toolset_20260401`. Each kind of tool has its own call event and its own result event:

| Tool kind | Call event | Result event |
| --- | --- | --- |
| Built-in (`agent_toolset_20260401`) | `agent.tool_use` | `agent.tool_result` |
| MCP | `agent.mcp_tool_use` | `agent.mcp_tool_result` |
| Custom | `agent.custom_tool_use` | `user.custom_tool_result` |

Add all three call events together for a full count. The custom row differs from the others: its result sits in the `user` namespace because your client sends it to the session, while built-in and MCP results come to you as `agent.*` events.